`claude plugin prune` is a command introduced in Claude Code 2.1.121. It removes orphaned auto-installed plugin dependencies. The same changelog entry gives a related form for uninstalling: `plugin uninstall --prune` cascades. Both belong to the plugin commands of Claude Code, Anthropic's agentic coding tool for the terminal.

```bash
claude plugin prune
```